Making a plugin available to one team while controlling it differently for another is done with group-level overrides, and SCIM groups work for this purpose. Beyond per-team availability, admins can pre-approve plugins, set distribution policies, and decide which plugins employees see in the first place. All of these controls belong to the organization's plugin marketplace for Claude Cowork, where each plugin is a bundle of skills, connectors, and subagents.